A data analyst named Rafael is building a daily dashboard for a retail chain. Management wants to see where employees' work with Claude happens: in which shared chat spaces, through which linked tools, and with which packaged abilities.

Three analytics endpoints in the Claude Platform Organization API cover those views. Get Chat Project Usage returns per-project activity, Get Connector Usage returns per-connector usage, and Get Skill Usage returns per-skill usage:

```
GET /v1/organizations/analytics/apps/chat/projects
GET /v1/organizations/analytics/connectors
GET /v1/organizations/analytics/skills
```

Each one reports on a given day, and each uses cursor-based pagination, so results come in pages that Rafael's code follows with a cursor. The chat project path has the extra segments `apps/chat`, while `connectors` and `skills` sit directly under `analytics`.